**Audio in a headless Zoom Video SDK bot on Linux**

A headless bot is a program that joins a session without a display. The `video-sdk/linux` skill in the partner-built Zoom plugin (GitHub repository anthropics/knowledge-work-plugins) rates the Zoom Video SDK's headless support as excellent on Linux, with Docker, and as limited on Windows/Mac. Linux audio asks more of the developer, however. PulseAudio is required and headless use needs virtual devices, whereas Windows/Mac has native audio and treats virtual devices as optional.

Packages form the first layer. The skill's apt list contains `libasound2` and `libpulse0`, and it adds `pulseaudio` for headless Linux. These are installed together with the rest of the SDK's dependencies: `build-essential`, `gcc`, `cmake`, `libglib2.0-dev`, `liblzma-dev`, `libgbm1`, `libxtst6`, `libgl1`, `libnss3` and eight XCB libraries (`libxcb-image0`, `libxcb-keysyms1`, `libxcb-xfixes0`, `libxcb-xkb1`, `libxcb-shape0`, `libxcb-shm0`, `libxcb-randr0` and `libxcb-xtest0`).

Configuration comes next, and the skill calls it critical for audio. The file `~/.config/zoomus.conf` holds two lines:

```
[General]
system.audio.type=default
```

The same setup creates `~/.zoom/logs` as the log directory.

The final layer is in the C++ code. The skill's quick start describes the session with a `ZoomVideoSDKSessionContext`, which carries `sessionName`, `userName`, a JWT in `token`, and the audio and video options. Its audio and video lines read:

```cpp
ctx.audioOption.connect = true;
ctx.audioOption.mute = false;
ctx.videoOption.localVideoOn = false;

// For headless: Virtual audio speaker
ctx.virtualAudioSpeaker = new VirtualSpeaker();
```

With these values the bot connects audio unmuted and keeps local video off. The `virtualAudioSpeaker` field receives a virtual audio speaker object, which the example creates as `new VirtualSpeaker()`.